A finance lead reading a ranked list of flagged providers asks where the dollar amounts beside each name come from. Later, her engineer reports that he can't guess this year's filename for the file behind them.

The fraud-detection skill in the anthropics/healthcare repository computes exposure dollars, the amount tied to flagged claims, from the `pfs` table. That table is the CMS Physician Fee Schedule (PFS) RVU file, a zip named on this pattern:

```
cms.gov/files/zip/rvu{yy}{q}-updated-MM-DD-YYYY.zip
```

The `{yy}` and `{q}` parts are placeholders for the release, but the trailing date suffix is unpredictable. The engineer cannot construct it, so the PFS RVU page has to be re-probed to find the actual name of the current file.